An engineering lead maintains a shared team wiki that records every add-on her group uses, along with who made it and where it came from. A colleague has just added a Claude marketplace plugin for handing work to other AI agents, and she needs to fill in the origin column.

The plugin is Delegating to Agents, and its listing gives the credit in one line: "Adapted by Lex from SigmaStudioz from davidondrej/skills (MIT)." That line supplies three details. The adapter is Lex from SigmaStudioz. The work that Lex adapted is davidondrej/skills. The MIT label, a license name, appears in parentheses after that original. Because the listing describes the plugin as an adaptation, her entry names both parties: Lex for the adapted plugin and davidondrej/skills (MIT) as its starting point.